If HIPAA-eligible processing is a requirement for PDFs given to Claude, the upload step has to be left out of the design. A document uploaded with the Files API and then cited as `{"type": "file", "file_id": ...}` in a message does not qualify, even though the Files API is otherwise suggested for large or repeatedly used PDFs. The route that does qualify is putting the PDF directly in the body of the Messages API request, which Claude Platform calls sending it inline.